Kenji is building an agent for a bike repair chain and wants to attach an existing memory store to a session. He knows the store's human-readable name but not which value the attachment needs. The value is the store's `id`. In the Anthropic Terraform provider (public beta), the `anthropic_beta_bedrock_memory_stores` data source lists stores in `items`, and each item's `id` is the unique ID of the memory store, in the form `memstore_...`. That ID is what he uses to attach the store to a session.

```hcl
data "anthropic_beta_bedrock_memory_stores" "stores" {}

output "store_ids" {
  value = [
    for s in data.anthropic_beta_bedrock_memory_stores.stores.items :
    { name = s.name, id = s.id }
  ]
}
```

The output pairs each `name` with its `id`, so Kenji can find the store he recognizes and copy the `memstore_...` value beside it.